**Q: Which extra beta headers do I need for memory, multiagent, and Outcomes in Claude Managed Agents?**

None of the three launched with its own header. All of them entered beta under the standard Managed Agents header, `managed-agents-2026-04-01`, which is the one that all endpoints required when Claude Managed Agents, Anthropic's fully managed agent harness, launched in beta on April 8, 2026.

The dates were:

- Memory: beta from April 23, 2026
- Multiagent orchestration: beta from May 6, 2026
- Outcomes: beta from May 6, 2026

Don't assume this for every Managed Agents feature. Dreams, a research preview that reorganizes memory stores, is gated by a separate header, `dreaming-2026-04-21`.